**"Better, faster, and cheaper": a customer's view of Anthropic's models**

Models that are "constantly getting better, faster, and cheaper" was one customer's description of Anthropic's work, offered with the view that Anthropic leads in model development and particularly in how quickly it releases models. The customer was eager to do two things next: deepen Claude's integration into its products via the Anthropic API and drive internal adoption. The words belong to Taylor McCaslin of GitLab, quoted in Anthropic's Claude Enterprise case study.